**Giving every hiring manager the same intake**

Recruiters benefit from holding a complete role spec ahead of the first call, and that is easier when all hiring managers go through an identical intake. In Claude Cowork, one person can build their intake questions, leveling guide, and spec template into a skill and pass it to teammates. The thing they share is their customized version of `/recruiting-pipeline`, the intake skill from the Human Resources plugin.